**Expressing Security posture scope rules as a Python function**

Security posture is the claude.ai page on which people attest to security controls, meaning they record how the organization stands on each one. The Compliance API exposes its data through the Activity Feed (changes) and a results endpoint (current results). This plain Python helper makes no API call. It reports what a Compliance Access Key's scopes allow.

```python
def posture_access(scopes: set[str]) -> dict[str, bool]:
    audit = "read:org_audit" in scopes
    return {
        "feed": audit or "read:compliance_activities" in scopes,
        "results": audit or "read:compliance_org_data" in scopes,
        "attested_by": audit or {
            "read:compliance_org_data",
            "read:compliance_user_data",
        } <= scopes,
    }
```

The variable `audit` appears in all three entries because `read:org_audit` opens the feed, the endpoint and the `attested_by` field. The narrower scopes differ by source: `read:compliance_activities` for the feed and `read:compliance_org_data` for the endpoint.

The third entry is stricter than the second. A key holding only `read:compliance_org_data` can call the endpoint, but reading `attested_by` without `read:org_audit` also takes `read:compliance_user_data`. That field carries the user ID of whoever attested, where the endpoint returns it, and it covers attestations made before you had access.

The feed has no such second step. Any key that covers the organization and returns `True` for `feed` can read the identifying details on an attestation activity that a person caused: their user ID, the email address they had at the time, and the IP address and user agent of the request.

All of these values are personal data, and the copies you keep last longer than the person's membership. Tell the people who attest before collection starts.